**`display_name` and `latest_version_id` on `BetaSkill`**

`display_name` and `latest_version_id` are fields of `BetaSkill`, the Skill object in the beta Skills namespace of the Anthropic Python SDK. Version 1.2.0 (2026-08-27) introduced them in place of `display_title` and `latest_version`. The keyword for `client.beta.skills.create()` changed from `display_title` to `display_name` too. `BetaSkillVersion`, the skill version type, became addressed by its `skver_…` `id`, and its Unix-timestamp `version` field was removed.

```python
skill.display_name       # was display_title
skill.latest_version_id  # was latest_version
```